**I've been reading the TRES Finance plugin's tres-tx-story skill. My guess is that the arrow x coordinates are hard-coded so the labels don't land on top of the nodes. Is that the reason?**

Yes. The tres-tx-story skill, which has Claude draw a transaction's asset movements in Claude Code, says these x values are derived from the node edges and must not be adjusted, because they keep labels in the clear gap between nodes. Outflow arrows, from the left wallet to the contract, run from x=136 to x=246 with a midpoint of 191. Inflow arrows, from the contract to the right wallet, run from x=410 to x=504 with a midpoint of 457. The gas arrow, for the network fee, runs straight down at x=90.